# Lecture notes: a desktop that exists to be screenshotted

Ordinary desktops assume a person looking at a monitor. Claude's computer use tool (`computer_toolset_20260801` on the Claude API) works from screenshots and issues mouse and keyboard actions, so its desktop is rendered by software on a virtual display, inside a sandbox that lets Claude interact safely with applications and the web.

Three Linux programs produce the picture. Xvfb supplies a virtual X11 display server, which renders the interface that Claude receives as screenshots and controls with the mouse and keyboard. Mutter acts as the window manager, and Tint2 draws the panel. The two together form a lightweight desktop environment with a consistent graphical interface.

A bare desktop can't finish a task, so applications come preinstalled. Firefox, LibreOffice, text editors and file managers are examples. Given the prompt "Save a picture of a cat to my desktop," a browser such as Firefox is available for finding the image.

So far the notes have covered three of the environment's five components: the virtual display, the desktop environment and the applications. The remaining two are code. Tool implementations carry out each request in the environment, and the agent loop program passes actions in and results out.

For a complete working example, study Anthropic's computer use reference implementation, found in the `computer-use-demo` directory of the `anthropics/claude-quickstarts` repository on GitHub. It runs everything inside a Docker container for security and isolation, and its port mappings let a person view the environment and interact with it.

**Review:** Name the display server (Xvfb), the window manager (Mutter) and the panel (Tint2).